**During an incident we saw signed Inference hooks requests with `source.application` set to `config-test`, roughly one a minute. Nobody clicked anything. What are they?**

Those are recovery checks. When sustained failures of your AI security server trip the Inference hooks circuit breaker (Claude Enterprise only), enforcement stops. Starting 3 minutes after the trip, Anthropic sends the same synthetic prompt that **Test connection** sends, at most about once per minute. It's signed like any other request and carries no user content.

Respond normally. Any valid verdict, allow or deny, resets the breaker and enforcement resumes. A webhook failure, such as a timeout or non-200 status, leaves it tripped and the checks continue. Even a server that handles only files must answer this prompt.